# Email thread: cleaning up our AWS KMS key policy

**From Tomas:** I want to replace the policy on the AWS KMS key we use for Anthropic's customer-managed encryption keys (CMEK). My plan is to move Anthropic's permissions into IAM, restrict callers by IP, and trim the workspace list. Objections?

**From Ines:** Three. Save the current policy first so we have a baseline:

```bash
aws kms get-key-policy \
  --region <REGION> \
  --key-id <KEY_ARN> \
  --policy-name default
```

(The Google Cloud KMS counterpart for checking a grant is `gcloud kms keys get-iam-policy <your-key-name> --project=<your-project-id> --location=<region> --keyring=<your-keyring-name>`.)

The IAM move won't work. Verification fails unless Anthropic's role has access in the key policy itself.

Trimming and IP rules are both risky. A `compartment_uuid` condition has to include the compartment ID of each workspace the key is attached to. A policy that lists workspaces but omits one produces the 400 error `cmek_key_disabled` for that workspace, and so does an IP condition that blocks Anthropic's outbound IP addresses. Those are the third and fourth causes to check, in that order, after a disabled key and removed access.

Finally, this key already protects data, so the new policy needs this statement for Anthropic to keep decrypting it:

```json
{
  "Sid": "AllowAnthropicCMEKDecryptExistingData",
  "Effect": "Allow",
  "Principal": {
    "AWS": "arn:aws:iam::915198916910:role/anthropic-cmek-client-us"
  },
  "Action": "kms:Decrypt",
  "Resource": "*",
  "Condition": {
    "StringEquals": {
      "kms:EncryptionContext:anthropic:compartment_uuid": ["<COMPARTMENT_UUID>"]
    }
  }
}
```

**From Tomas:** Current workspaces only in that array?

**From Ines:** No. It needs the compartment ID of every workspace the key is or was attached to.